# How to record a similar mark in a `/ip-legal:clearance` run

The `/ip-legal:clearance` skill belongs to the ip-legal plugin in Anthropic's claude-for-legal GitHub repository. It performs a first-pass trademark triage that produces flags for attorney review, not a clearance opinion. Whenever a similar mark turns up in a search or is supplied by the user, the skill tells Claude to capture six items.

1. **Write the mark** in its exact characters, with any stylization.
2. **Name its source.** This can be a TESS registration number, a Madrid designation, a state registry, a case citation, a domain or a social handle, whichever applies.
3. **Copy the classes and the goods-services description** from the register.
4. **Identify the owner.**
5. **State the status** as registered, pending, abandoned or cancelled. The skill says that a dead mark is not a bar, but it can be relevant to fame and to a predecessor's rights.
6. **Add the first-use date** if one is available.

One instruction governs all six steps: "Do not supplement silently." A USPTO registration number may appear in the output only if it came from the search that Claude ran. A mark that the user mentioned has to be described as coming from the user. Claude is told never to invent a registration and never to fill in a detail that the record doesn't support.

The sixth step shows how a gap is handled. When the search returns no first-use date, Claude is not to guess one. It writes "first-use date not available from search result" instead.